The course quiz that ends AI Fluency for Small Businesses on Claude Academy revisits three areas. The first is the 4D Framework together with its loops. The second is how the course applies that framework and those loops to research, business data and everyday workflows. The third is the course's guidance on AI use policies. All three areas are covered within the quiz's 7 questions.